Employees who still belong to their Claude Enterprise organization but have lost some role permissions, and who are no longer covered by a group spend limit, show the combined effect of their group being deleted. Both the permissions of the attached roles and any spend limit set on the group end for its members once the group is gone. In the Admin API, the request with this outcome is `DELETE /v1/organizations/rbac_groups/{rbac_group_id}`, which needs `write:rbac_groups` and is refused with 400 for identity-provider (`scim`) groups.